**How the default cap applies across linked apps**

The default cap in Linked billing (Claude Platform, beta) is a monthly US dollar amount that a customer sets for linked apps with no cap of their own. Each such app gets the full amount; it isn't divided among them. With a $100 USD default and three uncapped apps, every one of the three has a $100 USD cap. Removing an app's own cap moves it onto the default, and if the customer has no default, the app ends up with no cap.